An administrator who wants to see why a Claude Managed Agents agent was flagged has two ways to reach the risk detection findings, which appear grouped session by session. One way begins by selecting the risk on the **Risk detection** page. The other begins in the email about the flag, where the item to click is labeled **Review flagged agent**.